Kwame is building an internal inventory page for a university research lab, and he wants a column for each detail that Terraform can report about the lab's containers of agent memories on Amazon Bedrock. Before designing the table, he needs the full list of fields.

The Anthropic Terraform provider's `anthropic_beta_bedrock_memory_store` data source retrieves one memory store, a named container for agent memories, and exposes ten read-only attributes: `archived_at`, `backend`, `created_at`, `created_by`, `description`, `id`, `metadata`, `name`, `resource_arn` and `updated_at`. `backend` and `created_by` have nested attributes, `metadata` is a Map of String, and the other seven are Strings.

```hcl
data "anthropic_beta_bedrock_memory_store" "lab" {
  memory_store_id = "memstore_..."
}

output "lab_store_name" {
  value = data.anthropic_beta_bedrock_memory_store.lab.name
}
```

Because these attributes are read-only, Kwame can report them but cannot set them in the data block. The provider is in public beta and may have breaking changes.